Two students share a project. On one laptop, a panel of changes popped up beside the Claude Code transcript after the first edit; on the other, nothing appeared. Claude Code's `diff` mod opens its pane by itself on the main loop's first successful edit of a session, but only under conditions. The fullscreen layout must dock it beside the transcript, file checkpointing must be on, and the terminal must be wide enough: 144 columns if the person never chose, 110 if they kept the pane open before. Someone who closed it is left alone.

A subagent's edit or a shell command never makes the first ask. Nothing opens by itself where the surface does not report its layout, or where the session started in no repository. The second student can compare these conditions, or type `/diff`.